A market-research product uses a coordinator agent that hands pieces of work to subagents. The developer watches a run in her terminal and sees the coordinator's exchanges with them, yet one subagent returns weak results and she cannot follow its own work.

This comes from how the `ant` CLI displays multiagent Managed Agents sessions. The terminal view of `ant beta:sessions connect` follows the primary thread only. That thread includes the messages between coordinator and subagents, which explains what she sees.

The browser viewer follows every thread of a multiagent session. She opens it with `--web`:

```sh
ant beta:sessions connect sesn_011CZkZAtmR3yMPDzynEDxu7 --web
```

The flag serves the Console's session viewer from a local server on `127.0.0.1` and opens the browser. The terminal view is enough for tracking delegation, and the browser viewer is the one for inspecting the weak subagent's thread.